**Q: Tenant ID, subscription, resource: which of these does Anthropic see for Claude requests made in Microsoft Foundry? Is it only at setup?**

Anthropic receives all three, and it happens on each call, not just at setup. For every Claude call through Microsoft Foundry, Microsoft passes Anthropic identifiers for your Azure account. They include the tenant, the subscription, and the Foundry resource that the call went to. This holds under both hosting options, Hosted on Azure and Hosted on Anthropic.

What Anthropic retains from these calls is configured per Azure subscription. For questions about a given subscription's retention settings, contact either your Anthropic account team or your Microsoft seller.